**Someone told me Ambral's product architecture was basically borrowed from how its engineer used Claude Code. True?**

Yes, by his own account. Jack Stettner, CTO and sole engineer at the account management startup Ambral, said in Anthropic's November 2025 article on YC startups that the idea came from his development experience: "I think how well Claude Code subagents were doing and helping me do development is what inspired me to basically want to take those same sub-agents and use it for the research engine in the product itself." In development he used subagents to research several areas of the codebase in parallel. In the product, built on the Claude Agent SDK, each type of data has its own dedicated sub-agent.